`correct` records whether Claude classified a test ticket properly in Anthropic's Python ticket routing evaluation. It compares two strings: `actual_intent`, the label from the test case, and `intent`, the label extracted from Claude's reply. Each is stripped of surrounding whitespace first, and the prediction counts as right when the two are equal. The one-sentence summary that Claude also writes plays no part in this check.

```python
correct = actual_intent.strip() == intent.strip()
```